**We promote one container image through staging and production. What's the cleanest way to give it different Workload Identity Federation settings for the Claude API?**

Construct the Anthropic SDK client with no arguments, which is the recommended production pattern. The SDK then finds credentials in environment variables or the active profile. In Python:

```python
from anthropic import Anthropic

client = Anthropic()
```

The image stays identical everywhere, and each environment injects its own values for these five variables:

- `ANTHROPIC_FEDERATION_RULE_ID`
- `ANTHROPIC_ORGANIZATION_ID`
- `ANTHROPIC_SERVICE_ACCOUNT_ID`
- `ANTHROPIC_WORKSPACE_ID`
- `ANTHROPIC_IDENTITY_TOKEN_FILE`

Check that `ANTHROPIC_API_KEY` is unset in those environments, since it ranks above the federation variables and would silently override them.